A retry loop in a comic-book script assistant keeps resending the writer's note, "make the villain funnier," and receives status 400 every time. The conversation had just used up its spending limit.

Retrying cannot succeed. A Claude Managed Agents session (beta) that is at or over its session budget rejects any event that would start new work, `user.message` included. The error message names the settle events, those that resolve work already in progress, which are still accepted:

* `user.tool_confirmation`
* `user.tool_result`
* `user.custom_tool_result`
* `user.interrupt`

Settled results are recorded without a new model request, and the session stays paused. The assistant should stop retrying and update the session with a `max_list_cost` above its consumed list cost, or remove the budget, which cannot be undone. The note can be sent after that.